`/claude-api latency-optimize` decides whether to edit code from the wording of the request. Invoked bare, or given a question, it describes changes and leaves the code untouched. Given a request such as "make it faster", in whatever words, it applies the changes without asking whether to. Paid changes are an exception: a change that costs money is proposed together with its price and is not written in until the user has chosen a cost limit that covers it.